A team that wants a faster month-end close can cut reconciliation prep time with standardized templates, run independent reconciliations in parallel, and reconcile accounts ahead of time during the month, a practice called continuous reconciliation. It can also attach consequences for late submissions to clear deadlines, and automate depreciation, prepaid amortization and standard accruals, which are the dependency-free Level 1 entries. These five measures are the recommendations of the `close-management` skill, part of the finance plugin in Anthropic's knowledge-work-plugins GitHub repository.